**Q: I'm brand new to this and just finished building the Kotlin MCP client from the tutorial. What should I expect to happen when I launch it?**

Three things happen in order. First, the Model Context Protocol (MCP) Kotlin tutorial client connects to the server whose path you passed on the command line. Second, it lists the tools that the server makes available, in a line that starts with `Connected to server with tools:`. Third, it opens an interactive chat session in your terminal, printing `MCP Client Started!` and then a `Query:` prompt.

In that session you type queries, see tool executions as lines of the form `[Calling tool ... with args ...]`, and read the responses from Claude. Typing `quit` ends the session.